Making sure that an admin profile doesn't remain the active one in the `ant` CLI for the Claude API depends on what other profiles you have. If one was active before the admin sign-in, return to it; for `default`, that is `ant profile activate default`. If the admin profile is your only one, `ant auth logout --all` revokes the tokens and removes every profile and credential. In the first case the admin credential survives on disk, and removing it, along with revoking its tokens on the server, is the job of `ant auth logout --profile admin`.